An agent's prompts, skills and tool descriptions can still carry instructions that someone wrote with an older model in mind. Anthropic offers a way to find those leftovers and get suggested fixes in the form of a diff. The Claude API skill that can do this is `/claude-api prompt-audit`, which is also one of the four skills chained together in Anthropic's migration kit for moving multi-agent systems to a single agent loop.